Webhooks (Read & Write) is a Claude GitHub App permission that must be approved on the App's installation before automatic sync works for a GitHub-synced organization plugin marketplace on Claude's Team and Enterprise plans. Installations created before the permission was introduced don't have it approved yet. For those, GitHub displays a prompt reading "Claude is requesting updated permissions," and a repository admin or organization admin has to approve it.